Before a meeting with a policy's owner, a product counsel at a software firm wants the new rule and the current policy wording side by side.

In Anthropic's claude-for-legal repository, the regulatory-legal plugin's `policy-diff` skill produces that view. Whenever a requirement is a direct hit (a policy explicitly covers the topic) or an indirect hit (a policy covers a related topic), Claude is told to read the policy and fill in this block:

```markdown
### Requirement [N]: [name]

**New rule requires:** [requirement]

**Our policy ([name], last updated [date]) says:**
> "[relevant excerpt]"

**Gap:** [None — policy already covers this | Partial — policy addresses X but not Y | Full — policy contradicts or doesn't address]

**Change needed:** [specific — "add a paragraph on X" not "update the policy"]

**Policy owner:** [from index]
```

The policy appears as a quoted excerpt with its name and last-updated date, and the owner comes from the policy library index. The result is a draft for attorney review.